**`metadata` in Update Environment**

`metadata` is an optional body parameter of the Claude API's beta Update Environment method, called with `POST /v1/environments/{environment_id}`. It is a map of user-provided key-value pairs attached to the environment. The parameter also handles removal: a key whose value is set to null or to an empty string is deleted. An empty string therefore does not get saved as a metadata value in an update.